**Turning a token command into a header**

Kwame's platform team already has a small command-line tool that issues workspace tokens. Now the proxy guarding their Claude apps gateway, the self-hosted service between Claude Code and the model provider, expects that token in a header, and he needs Claude Code to pick it up.

Claude Code v2.1.341 or later gets the header from the script named in its `customHeadersHelper` settings key. The script has to be executable, has to be installed on each developer machine, and prints the header as JSON. Kwame saves this as `/usr/local/bin/gateway-headers.sh`:

```bash
#!/bin/sh
token=$(get-workspace-token) || exit 1
printf '{"X-Workspace-Token": "%s"}\n' "$token"
```

Here `get-workspace-token` is a stand-in, so he replaces it with the team's real token command. `X-Workspace-Token` is the header name in this example. Claude Code reruns the script to refresh the token.